Telling a known binder apart from scrambled and decoy sequences shows that a checking pipeline is not trivially fooled. It does not show that newly designed binders bind their target. This distinction about control sequences is one of the caveats on binding evidence that Claude is told to use, verbatim or close to it, in dossiers for de novo miniprotein binders. It comes from the honest-limits language of the binder-gauntlet skill in Anthropic's life-sciences GitHub repository.